**Where does the prior-auth skill save the final decision, and what's the top-level structure of that file?**

The Decision & Notification subskill of Anthropic's Prior Authorization Review Skill (repository anthropics/healthcare) writes the final decision record to `waypoints/decision.json`. At the top level it holds `request_id`, `decision_date` as an ISO datetime, and four objects: `decision`, `rationale`, `audit` and `notification`. Two of those objects look like this:

```json
"rationale": {
  "summary": "...",
  "supporting_facts": ["...", "..."],
  "policy_basis": "..."
},
"notification": {
  "letter_file": "outputs/notification_letter.txt",
  "sent_date": "..."
}
```

In `rationale` you find a summary, a list of supporting facts and the policy basis for the decision, while `notification` points to the provider letter and records the date it was sent.